Claude Tag sometimes replies unprompted to one of your own members in a Slack Connect channel shared with another company. An unmentioned message from a person at the other company isn't taken as a request when it's posted outside a thread Claude belongs to; Claude receives it as context only. The unprompted replies cover some of your members' messages, not all, and they happen while the channel has **Respond automatically** turned on.